Screenshots and zoom images, the captures an application returns in a `tool_result` to Claude's computer use or browser use toolset, must be sized by the application itself. The Claude API does not resize them, and one that exceeds the model's limits draws a validation error. Resize each capture so that it fits before returning it. The coordinates Claude sends back then refer to the smaller image, so scale them up to the screen's dimensions before acting on them.